**Latency requirements lock me into `low` effort on Claude Opus 4.8, but it skims over multistep problems. Any options?**

Add targeted guidance to the prompt. The usual remedy for shallow reasoning on Claude Opus 4.8 is raising the effort parameter, which trades intelligence against token spend, to `high` or `xhigh`. When latency rules that out and you must stay at `low`, tell the model that the task calls for careful reasoning:

```text
This task involves multistep reasoning. Think carefully through the problem before responding.
```

This addresses a known risk: Claude Opus 4.8 respects effort levels strictly, and moderately complex tasks at `low` have some chance of being under-thought.